**A new hire asks whether scripted lookups have their own storage rules**

A crossword app lets Claude Sonnet 5.5 write one script that queries a word database dozens of times while building a puzzle. A newly hired engineer asks whether what those scripts produce follows a separate retention schedule from ordinary sandboxed code.

It does not. The app uses programmatic tool calling on Claude Platform, in which Claude's code calls the developer's tools from inside a code execution container (tool version `code_execution_20260120` or later). The feature is built on the code execution infrastructure and runs in the same sandbox containers. Container data, which includes execution artifacts and outputs such as the script's results, is retained for up to 30 days. Programmatic tool calling is not eligible for zero data retention, and it is not HIPAA eligible.